**Q: Eval for a Claude classifier. Some inputs should be flagged, some shouldn't. Is accuracy enough as the metric?**

Not alone. When an eval's input set contains both positives (cases that should be flagged) and negatives (cases that should not), report the confusion-matrix metrics: precision, recall and specificity. Precision is the share of flagged items that really were positives. Recall is the share of real positives that the app caught. Specificity is the share of real negatives that it correctly left alone. A single accuracy figure merges these, so it doesn't show whether your Claude app's errors are missed positives or false alarms. Propose the three metrics when you agree on the grading method.